**Q: Do I have to launch my MCP server in another terminal before my C# client can talk to it?**

Not with the approach in the C# Model Context Protocol (MCP) client tutorial. The client starts the server itself and communicates with it over stdio (standard input and output). You describe the server's launch command in a `StdioClientTransport` and hand that transport to `McpClient.CreateAsync`:

```csharp
var clientTransport = new StdioClientTransport(new()
{
    Name = "Demo Server",
    Command = command,
    Arguments = arguments,
});

await using var mcpClient = await McpClient.CreateAsync(clientTransport);
```

Here `command` is a string such as `"python"`, `"node"` or `"dotnet"`, and `arguments` is the string array passed to that command. The tutorial derives both from the client's command-line argument. `McpClient.CreateAsync()` initializes the client with that transport type and the command that runs the server.